**Two switches before anyone can bring history over**

Marcus manages IT at a furniture maker that is leaving Claude Enterprise for Claude Desktop on 3P, the desktop app running on the company's own cloud provider. He changed a setting on the desktop side, yet pilot users still can't pull in their old conversations.

Importing history from a Claude Enterprise organization depends on two settings. Both are off by default, and both must be on. The first is in claude.ai, where an Owner or Primary Owner goes to Organization settings > Data and privacy and turns on "Allow members to export their own data." The second is the import wizard in Claude Desktop, which an admin turns on. Marcus had done only the second, so he asks an Owner to handle the first. In a HIPAA-ready organization, member data export can't be turned on at all.